**Does the token-refresh example in the Zoom plugin's OAuth skill include working code I can copy?**

No. The file `partner-built/zoom-plugin/skills/oauth/examples/token-refresh.md`, part of the partner-built Zoom plugin for Claude in Anthropic's `knowledge-work-plugins` GitHub repository, contains no implementation of its own. For implementation details it sends readers to the OAuth skill's concept page, `../concepts/oauth-flows.md`, and to four official Zoom sample repositories on GitHub:

- https://github.com/zoom/oauth-sample-app
- https://github.com/zoom/server-to-server-oauth-token
- https://github.com/zoom/server-to-server-oauth-starter-api
- https://github.com/zoom/user-level-oauth-starter

Apart from its "Token Refresh" heading, that pointer and the list of links are the whole page, so anyone looking for token-refresh details needs to open the concept page or one of those repositories.